**Our district is looking at AI tools for staff. Is there a free Claude option for a whole district, and how long does it stay free?**

Yes. On August 28, 2026, Anthropic made Claude for Teachers available to U.S. K-12 schools and districts as a free Enterprise offering, which means a school or district can take it on as an organization. The offer applies to qualifying organizations, and Anthropic says it is free for them through July 30, 2028. School and district leaders start by verifying their district.